A deployment that wants the anthropics/commerce-agents shopping agent on Microsoft Foundry has two ways to authenticate: an Azure API key, or Entra ID through `azure_ad_token_provider=`. The deployment guide configures the memory model as `ShoppingAgentConfig(memory_model="claude-haiku-4-5")` for this platform. It then hands `ShoppingAgent` a `client` built from `AsyncAnthropicFoundry`, shown here with the API key option:

```python
from anthropic import AsyncAnthropicFoundry

client = AsyncAnthropicFoundry(resource="your-resource", api_key="your-azure-key")
```